**Is there any way to get a heads-up on cost before Claude Code sends the first request when I reopen a long, old conversation?**

A `SessionStart` hook can do it in Claude Code v2.1.251 or later. When the input's `source` is `"resume"` or `"fork"` and the transcript holds at least one response from Claude, the hook receives four additional fields:

- `seconds_since_last_response`
- `context_tokens`
- `prompt_cache_likely_expired`
- `estimated_cache_write_usd`

With these, the hook can report what resuming a stale conversation costs ahead of the first request, for example by putting the figures in a `systemMessage`. Both conditions must hold, so a resumed transcript with no response from Claude yet doesn't get the fields.